A beekeeping app's developer wants Claude to log hive inspections. So far he has described his logging function in a paragraph of the prompt and picked arguments out of the reply with string matching.

The Claude API has a structured route: send a `tools` array alongside the user message. In Anthropic's "Build a tool-using agent" tutorial, each tool has a `name`, a `description` and an `input_schema`, a JSON Schema object describing the arguments Claude should pass. The schema can include nested objects, arrays and optional fields. With the Python SDK:

```python
import anthropic

client = anthropic.Anthropic()

tools = [{
    "name": "log_inspection",
    "description": "Record a hive inspection.",
    "input_schema": {
        "type": "object",
        "properties": {
            "hive": {"type": "string"},
            "date": {"type": "string", "format": "date"},
        },
        "required": ["hive", "date"],
    },
}]

response = client.messages.create(
    model="claude-opus-5-6",
    max_tokens=1024,
    tools=tools,
    messages=[{"role": "user", "content": "Log hive B for March 30, 2026."}],
)
```

When a call is needed, the response has `stop_reason: "tool_use"` and a `tool_use` block carrying the arguments.